A packaged skill handed back to the user is the end point of an iterative process, and packaging comes after both Claude and the user are satisfied. Before that, Claude works out what the skill is about, writes a draft or edits an existing one, tries it by running claude-with-access-to-the-skill on test prompts, and goes over the outputs with the user, repeating as needed. This sequence is the core loop of Anthropic's skill-creator skill, kept in the claude-plugins-official repository on GitHub.